**Image token cost of a PDF page**

The image token cost is what each PDF page's image consumes in the Claude API, where every page is converted into an image. It is capped at 1,568 visual tokens per page, and the cap is the same on every Claude model. The reason is that the API fits page images within the limits of the Standard resolution tier. Tokens for the page's extracted text are counted in addition.